**Using GitHub-hosted plugins without an SSH key**

Some Claude Code users have no SSH key for GitHub. They meet the issue in three places: a marketplace added by `owner/repo` shorthand, a plugin entry with a `github` source, and a `git-subdir` entry written as `owner/repo`. One environment variable covers all three, and for the marketplace it also bypasses the SSH probe that Claude Code would otherwise run before cloning. Marketplace operators should tell these users to set it:

```
CLAUDE_CODE_PLUGIN_PREFER_HTTPS=1
```